Before estimating the work, the tech lead of a marina berth-booking app wants a one-page inventory of every object that an agent integration could touch. Claude Managed Agents (beta) gives her fifteen SDK resources, all under the `beta` namespace: `client.beta.*` in Python and TypeScript, `client.Beta.*` in Go. They fall into six families:

- Agents (`agents`) and agent versions (`agents.versions`).
- Environments (`environments`) and environment work for self-hosted setups (`environments.work`).
- Sessions (`sessions`), with session events, session threads and session resources nested beneath them.
- Deployments (`deployments`) and deployment runs (`deployment_runs`, spelled `deploymentRuns` in TypeScript).
- Vaults (`vaults`) and their credentials (`vaults.credentials`).
- Memory stores (`memory_stores`), with memories and memory versions nested inside.

Files and Skills are separate APIs that are out of beta and need no beta header.